Users who want clinical research and FDA guidance summarized without drafting a protocol need only Steps 0 and 1. Intervention details are gathered first through `references/00-initialize-intervention.md`, the research follows through `references/01-research-protocols.md`, and a formatted summary comes at the end. Completion status is checked before each step, so work already recorded as finished in `waypoints/intervention_metadata.json` is not repeated. These two steps make up the Research Only workflow of the clinical-trial-protocol skill, which is found in Anthropic's anthropics/healthcare repository on GitHub.